**Discovering which prompts an MCP server has**

To find out which prompts and prompt templates are available, a Model Context Protocol (MCP) client asks the server for a list of them. In version 2026-07-28 this request is paginated, so its parameters use the type `PaginatedRequestParams`, and the client cannot leave `params` out. The method that does this is `prompts/list`, and the request is defined as `ListPromptsRequest`.

```ts
interface ListPromptsRequest {
  jsonrpc: "2.0";
  id: RequestId;
  params: PaginatedRequestParams;
  method: "prompts/list";
}
```